From the Docker host itself, requests to the agent server work. From the front-desk computers at a chain of dental clinics, where staff use an appointment-reminder agent, connections to port 8400 stopped going through once the stack moved past release 0.14.0.

The behavior is intended. In self-hosted Claude Managed Agents releases after 0.14.0 on Docker Compose, port 8400 listens only on `127.0.0.1`, the loopback address, which only the Docker host itself can reach. Clients on other machines can't connect to it directly.

To serve remote clients, put a TLS proxy on the Docker host. The front-desk software then connects to the proxy, which sits on the same machine as port 8400. A team upgrading a Compose deployment from 0.14.0 or earlier should plan the proxy as part of the upgrade if any client runs on another machine.